**Where do I find the invoice for my Claude Max plan? I bought it on the website.**

For Claude Pro, Max, and Ultra plans purchased on the web, invoices are listed in your settings:

1. Click your initials or name in the lower left corner and select "Settings" from the menu.
2. Go to Settings > Billing.
3. Find the Invoices section.
4. Click "View" next to the invoice you want to open.

These steps apply to web purchases. People who subscribed through Claude for iOS or Claude for Android get their receipts through their Apple App Store or Google Play account, because the app store handles those payments.